403 and 401 are the statuses that the Admin API member sign-out endpoint uses for problems with the key. The endpoint, `POST /v1/organizations/users/{user_id}/sign_out`, is in beta for Claude Enterprise organizations and signs a member out on every browser and device.

* **403:** the key lacks the `write:members` scope.
* **401:** the key is missing, invalid, or deleted, or it was created for a parent organization and isn't bound to one organization.